**Annotated listing: a capped `pause_turn` loop with error handling (Claude Messages API, Anthropic Python SDK)**

The function below drives a request that uses server tools until Claude stops pausing. `pause_turn` is the stop reason returned when the server-side tool loop reaches its iteration limit. The listing applies to requests that don't enable Resumable Messages (beta).

```python
def run_turn(client, user_query, tools, max_requests=5):
    messages = [{"role": "user", "content": user_query}]
    container_id = None                                   # (1)
    paused = []

    for _ in range(max_requests):                         # (2)
        response = client.messages.create(
            model="claude-opus-5-6",
            max_tokens=4096,
            messages=messages,
            tools=tools,
            container=container_id,
        )
        if response.stop_reason != "pause_turn":          # (3)
            return paused, response

        messages.append({"role": "assistant", "content": response.content})
        paused.append(response)                           # (4)
        if response.container:
            container_id = response.container.id          # (5)

    return paused[:-1], response                          # (6)


try:
    earlier, last = run_turn(
        client,
        "Simulate 10,000 dice rolls and summarize the results.",
        [{"type": "code_execution_20250825", "name": "code_execution"}],
    )
except anthropic.APIStatusError as e:                     # (7)
    match e.status_code:
        case 429:
            print("Rate limit exceeded")
        case 500:
            print("Server error")
```

1. No container exists before the first request, so the ID begins as `None`.
2. The cap of five requests keeps repeated pauses from looping forever.
3. Any other stop reason ends the loop at once.
4. The last response holds only the closing part of the turn. Saving the paused ones lets the caller show the whole turn or continue the conversation.
5. Returning the ID keeps the turn's files. Without it, the following request gets a new container and earlier files are lost.
6. If Claude is still paused at the cap, the caller receives the last response, whose `stop_reason` is still `pause_turn`.
7. Failed requests never produce a `stop_reason` to inspect. They surface as `anthropic.APIStatusError`, where 429 means the rate limit was exceeded and 500 means a server error.